**I removed PyPI access from our Claude Code cloud environment a while ago, yet a session that was already open still downloads packages. Shouldn't changes apply within a minute?**

That one-minute figure has a condition. After you change an Anthropic-hosted environment's network access, existing sessions follow the new setting within about a minute for requests sent through the agent proxy, such as those from `curl`.

Requests to some package registries, including npm and PyPI, and to some content delivery networks (CDNs) skip the agent proxy. If you remove access to one of these hosts, sessions that were already running might still reach it. What you're seeing matches that exception, so don't rely on the change to cut off an existing session from those hosts.